**The Decision Memo**

The Decision Memo is an exercise in the Delegation and Diligence lesson of Claude Academy's AI Fluency for Creative Work course. You run one real project through the full outer loop and produce a one-page decision you can stand behind. The starting position is no AI, and the analysis determines whether you opt in and, if so, how.